**Which resolutions can be named in Zoom Video SDK for Linux code?**

Five resolutions are available by name: 90P, 180P, 360P, 720P and 1080P. A developer writing C++ against the Zoom Video SDK for Linux refers to them as `ZoomVideoSDKResolution_90P`, `ZoomVideoSDKResolution_180P`, `ZoomVideoSDKResolution_360P`, `ZoomVideoSDKResolution_720P` and `ZoomVideoSDKResolution_1080P`. This list comes from the Linux API reference that ships with the Zoom plugin in Anthropic's knowledge-work-plugins repository. All five constants belong to one enum, whose name is also their shared prefix: `ZoomVideoSDKResolution`.

```cpp
ZoomVideoSDKResolution_90P
ZoomVideoSDKResolution_180P
ZoomVideoSDKResolution_360P
ZoomVideoSDKResolution_720P
ZoomVideoSDKResolution_1080P
```